Couples use a wedding-planning assistant for months in one continuous conversation. To keep the history manageable, the developer chops off the oldest turns, and the assistant forgets the venue. She also needs to change its instructions and tools once the contract is signed.

On Claude Models on Google Cloud (Anthropic managed), the Claude API run by Anthropic behind a Google Cloud project, mid-conversation system messages are available for the instruction change. Mid-conversation tool changes and turn-scoped system messages accompany them in beta.

For the growing history, the candidates to replace her chopping code are context editing, threshold compaction and on-demand compaction, which comes with the tool runner compaction helper. All of these are beta. Message threads and Resumable Messages are offered in beta as well. That leaves mid-conversation system messages as the only feature in this group without the beta label.